**Code review: a script that writes a memory on Amazon Bedrock**

The change under review calls the beta Create a Memory endpoint of the Claude API on Amazon Bedrock, which adds a text document (a memory) to a memory store.

```bash
curl https://bedrock.$AWS_REGION.amazonaws.com/anthropic/v1/memory_stores/$MEMORY_STORE_ID/memories \
    -H 'Content-Type: application/json' \
    -H 'anthropic-version: 2026-10-21' \
    -H 'anthropic-beta: managed-agents-2026-04-01' \
    --aws-sigv4 "aws:amz:$AWS_REGION:bedrock" \
    --user "$AWS_ACCESS_KEY_ID:$AWS_SECRET_ACCESS_KEY" \
    -H "x-amz-security-token: $AWS_SESSION_TOKEN" \
    -d '{"content": "", "path": "projects//foo/../notes.md"}'
```

**Signing: approved.** The request uses AWS SigV4 through `--aws-sigv4 "aws:amz:$AWS_REGION:bedrock"`, passes the AWS key pair with `--user`, and sends the session token in `x-amz-security-token`.

**Path: three defects.** First, the leading `/` is missing, and every path has to start with one. Second, the double slash produces an empty segment, which is not allowed. Third, `..` is forbidden as a segment, as is `.`. A valid replacement is `/projects/foo/notes.md`. Keep any path to between 1 and 20 segments, and pick one capitalization, because paths are case-sensitive.

**Path: if it will later come from user input.** Validate it before sending. Control characters, format characters, and the line and paragraph separators U+2028 and U+2029 are all excluded. The string must be in Unicode Normalization Form C and may be no longer than 1,024 bytes. The schema lists minLength 2 and maxLength 1024, so a bare `/` is too short.

**Content: confirm the intent.** An empty string is valid, and `""` creates an empty memory. If the script is meant to load real notes, they must be UTF-8 text of at most 100 kB, which is 102,400 bytes.